**Q: We just hooked up Blackthorn Forge MCP and I'm staring at an empty chat box. What kinds of things do people ask?**

Blackthorn lists six typical requests to Claude for Blackthorn Forge MCP, its MCP server for Salesforce events:

- "What's registration looking like for the Q3 conference, give me the funnel and where people drop off"
- "Clone last year's user conference into a new event for October"
- "Add a dietary-restrictions question to the registration form"
- "Which sponsors haven't been invoiced yet"
- "Export the VIP segment as a CSV"
- "Schedule the reminder email for everyone who hasn't checked in yet"

The six cover reporting, event cloning, forms, sponsors, exports and email.